**Versions 1.1.0 and 1.2.0 of the Anthropic Go SDK**

Versions 1.1.0 and 1.2.0 of the Anthropic Go SDK (`anthropic-sdk-go`) were both released on 2025-05-22 with the same feature entry. They added the Claude 4 models, the Files API, the code execution tool and the MCP connector, among other things. Web search capabilities were already present, having been added in the pre-release 0.2.0-beta.4 on 2025-05-18.